**`vault_credential_id` in a credential deletion response**

`vault_credential_id` is a string field of the `BetaManagedAgentsDeletedCredential` object, which the Claude API's beta Delete a Credential endpoint returns as confirmation. The field holds the unique ID of the credential that was deleted from the vault. These IDs have the form `vcrd_...`, as in this line of a response:

```json
"vault_credential_id": "vcrd_011CZkZEMt8gZan2iYPQfSkw"
```